Before every release, a mobile app developer named Yuki copies the branch, commit and time into a note so that later steps know what is being shipped. She wants a Claude Code slash command to capture those details.

The initialize command in the deployment workflow example of advanced-workflows.md (command-development skill, plugin-dev plugin, anthropics/claude-plugins-official) does it. Its frontmatter, the YAML settings at the top of the command file, reads:

```markdown
---
description: Initialize deployment
argument-hint: [environment]
allowed-tools: Write, Bash(git:*)
---
```

It writes this YAML state to `.claude/deployment-state.local.md`:

```yaml
---
workflow: deployment
environment: $1
branch: !`git branch --show-current`
commit: !`git rev-parse HEAD`
stage: initialized
timestamp: !`date -u +%Y-%m-%dT%H:%M:%SZ`
---
```

`$1` is the first argument, the environment that Yuki types after the command. The !` syntax runs bash to fill in the branch, commit and timestamp. The command then tells her to run `/deployment-validate`, which reads the same file.